**Worked example: narrowing a federation rule with the Anthropic Terraform provider**

A team manages an `anthropic_federation_rule` with `applies_to_all_workspaces = true`. It also has two `anthropic_federation_rule_workspace` resources, one for a staging workspace and one for a sandbox workspace. Each such resource enables a rule in one additional workspace, beyond the single workspace that the rule's own `workspace_id` covers.

**First attempt.** An engineer destroys the sandbox resource, expecting to cut off the sandbox. The rule stays enabled there. As long as `applies_to_all_workspaces` is `true`, the rule works in every workspace, and the destroy only took sandbox off the `workspace_ids` list.

**Second attempt.** The engineer changes two arguments and applies them together:

```hcl
resource "anthropic_federation_rule" "ci" {
  # other arguments omitted
  applies_to_all_workspaces = false
  workspace_id              = "wrkspc_00000000000000000000000"
}
```

Now the rule is enabled only where `workspace_ids` says. The engineer reads that attribute and sees staging alongside the workspace just set, since the list can hold more than the rule's own `workspace_id`.

**A later surprise.** A colleague archives the rule outside Terraform. For most objects, the next plan would warn that the object is gone and propose creating it again. The engineer's login lacks the `org:admin` OAuth scope, so the plan produces an error. That exception applies to federation resources, service accounts, and workspace service accounts whenever the credential is a federation profile or a login without `org:admin`.